An engineer at a music-licensing marketplace plans to copy every Access Transparency event into storage so she has something to compare against later. She asks whether a smaller artifact could serve as the reference point for the whole history.

The checkpoint of Claude Platform's Access Transparency transparency log (beta) does that job. The log is a Merkle tree whose leaves are serialized events, and a checkpoint is a short text document with three statements: the log's origin (its fixed identifying string), its current size, and the root hash that commits to every leaf. Anthropic publishes a new checkpoint each time the log grows. Each one is signed by one or more of the log's signing keys, so her verifier should expect that several signatures may be present. She reads checkpoints through the Compliance API and keeps the last one she verified in durable storage.